**Business Overview in the S&P Global IB/M&A tear sheet**

The Business Overview is a pitchbook paragraph of 4-6 sentences in the investment banking / M&A tear sheet defined by S&P Global's tear-sheet skill. Claude is told to rewrite the company description and not to paste the one from CIQ (S&P Capital IQ). The paragraph characterizes the revenue model (recurring vs. transactional, subscription vs. license), names the customer base at scale, identifies competitive moats by name, and frames the growth vectors that would matter to a buyer or seller. Its tone should be confident and specific.